**Finding which design systems the whole organization can pick**

When a user on a Claude Team or Enterprise plan begins a new artifact, they're shown the design systems (saved colors, fonts, and components) shared across the organization, with the default preselected. To check which ones those are, who owns each, and how recently each changed, open Organization settings > Artifacts and look under Design systems.